`/analyze-bond-basis`, the bond futures basis command in the LSEG Financial Analytics Plugin, asks the user for two inputs. The first is required: the RIC, or instrument code, of the bond future. The second is optional: a market data date, which defaults to today. The command's example RICs are FGBLc1 for the Euro Bund, TYc1 for the US 10Y Note and FFIc1 for the UK Gilt. Its argument hint reads:

```yaml
argument-hint: "<bond future RIC e.g. FGBLc1>"
```